**A one-line prompt tweak that costs the whole cached history**

Picture a support chat on the Claude Messages API with forty cached turns. The developer adds "Answer in Spanish." to the end of the system prompt, and the next request gets no cache hit on the prompt or on any of those turns. Prompt caching hashes the prefix in order and needs an exact match, so a change early in the request alters the hash for what comes later. The edited element is the top-level `system` field, which is hashed before all of `messages`.